**Just me, or everyone?**

Two colleagues at a design agency have similar wishes. Mei, a front-end developer, would rather not have Claude Code write multi-agent workflows in her own sessions. Dario, the IT lead, is considering removing them for all staff. Claude Code calls these dynamic workflows and has a separate key for each goal.

Mei's choice is personal, so she uses `enableWorkflows`, which turns dynamic workflows on or off just for her. In `~/.claude/settings.json`:

```json
{
  "enableWorkflows": false
}
```

The **Dynamic workflows** toggle in `/config` writes the same key to her user settings.

Dario's choice affects everybody, so he uses `disableWorkflows`, for example in the managed settings the agency deploys:

```json
{
  "disableWorkflows": true
}
```

If Dario does this, no one can undo it with `enableWorkflows: true`.